**Which Claude model answers a spoken question**

A user whose most recent text chat ran on Opus and who then starts talking aloud with Claude begins with Opus, moved automatically to its latest generation. The same holds when the last text model was Sonnet or Haiku. The subscription plan determines the set of models on offer, and Claude Fable cannot currently be used for spoken conversations. Drawing on text chat's models in this way lets harder questions be asked aloud in voice mode.